Arguments to `client.messages.stream` in the Anthropic Ruby SDK are the usual Claude API message parameters: `model`, `max_tokens` and `messages`. The call returns a stream object, from which the response is then read. In this example, where `client` is the SDK client, the model is written as a Ruby symbol, `:"claude-opus-5-6"`, and the conversation is an array holding one hash with a `role` and a `content`.

```ruby
stream = client.messages.stream(
  model: :"claude-opus-5-6",
  max_tokens: 64000,
  messages: [{ role: "user", content: "Write a haiku" }]
)
```